"Time well-spent" is labelled the ultimate measure of success in one of Anthropic's research-planning skills. It appears as the last item of the 2-year outcomes, the final one of three time horizons; the other two are the immediate outcomes after completing the workflow and the 6-month outcomes. The skill that ranks its expected outcomes this way is scientific-problem-selection, part of the bio-research plugin in the knowledge-work-plugins repository on GitHub.